**Q: Am I right that it cost nothing to attend Code with Claude: Extended San Francisco? If so, how did people get in?**

You are right about the cost. In-person attendance at Anthropic's May 7, 2026 event was free. Getting in was a separate matter, because space was limited. Given the demand for in-person attendance at Code with Claude, Anthropic said invites to Code with Claude: Extended were made to existing applicants, meaning people who had already applied. The Extended day itself was just for independent developers and early-stage founders.